`filename` and `title` carry no usable value on Claude Compliance API activities that concern a file, project document or artifact. As of September 24, 2026, each of these fields is `null`, an empty string, or left out of the record. The rule applies to history too: activities recorded before that date come back the same way. An Activity Feed handler should expect all three forms.